**Why a Claude response may have no resumption token**

A developer enables resumption on a Claude API request, gets a brief response, and finds no token to continue the turn with. Length is one possible explanation. Pausing a turn and finishing it in a later request is meant for long outputs, such as a 20,000-word guide, and a token isn't guaranteed when the response is short. That caveat belongs to the beta feature called Resumable Messages.